A Claude Code plugin that keeps loading after you turned it off in your user settings is being switched back on by a settings source that ranks higher. Your `false` in `~/.claude/settings.json` loses to a `true` in that source. To learn which source it is, look at the plugin's row in `/plugin` or in the output of `claude plugin list`. The row reads `Disabled in ~/.claude/settings.json but still loads` and then identifies the source, with wording such as `— project settings enable it, which overrides your user setting`.